**Prompting patterns for Claude Fable 5.1 agents**

Five prompting patterns address specific Claude Fable 5.1 agent behaviors:

- **Batch independent tool calls:** for loops that issue one call per turn.
- **Prefer targeted edits:** for whole files rewritten over small changes.
- **Keep changes and tests to what the task asks for:** for unrequested fixes, extensions, or extra committed test files.
- **Let the lead agent keep working:** for a lead that idles while subagents run.
- **Finish the whole task:** for turns that end early or ask permission for work already requested.